**Preserve the structure or redesign it**

Whether to keep a codebase's structure or redesign it completely is the chief early decision in an AI code migration, according to Anthropic's July 16, 2026 article on migrations with Claude Code. Mike Krieger redesigned in his TypeScript port, a case that calls for a design document. Jarred Sumner kept Bun's structure when moving it to Rust, a case that calls mainly for lookup tables mapping types and idioms across languages, with harder components referred to the gap inventory (the list of code needing refactoring). In both cases the resulting artifact is called the rulebook.